The Learning Output Style plugin for Claude Code sorts code into two groups, according to its claude.com marketplace listing. One group is code worth writing yourself: algorithm choices, design patterns and data structures. The other is boilerplate that Claude should handle directly: configuration, CRUD (create, read, update, delete) operations and obvious implementations.